**Zoom plugin Meeting SDK Web preflight: what order do the checks go in?**

The 5-Minute Preflight Runbook for Meeting SDK Web, part of the partner-built Zoom plugin for Claude, has eight numbered parts:

1. Confirm the integration surface.
2. Confirm required credentials.
3. Confirm lifecycle order.
4. Confirm event/state handling.
5. Confirm cleanup and upgrade posture.
6. Run quick probes.
7. Apply the fast decision tree, which maps symptoms to likely causes.
8. Consult the source checkpoints, a list of official docs and raw docs in the repository.

The whole sequence is meant to run before deep debugging, so the five confirmation steps come ahead of the probes and the symptom-based diagnosis.